A public library's reference bot pulls passages from its local-history collection. The developer begs Claude in the prompt to add footnote numbers and estimates request size by dividing the character count.

Three Claude API features replace those habits. Search results let a request carry retrieved passages through the `search_results` source in `/v1/messages`. Citations, also on `/v1/messages`, take the place of the home-made footnotes. Token counting at `/v1/messages/count_tokens` counts tokens before a request is sent.

In the Messages API, all three are rated a full "Yes" for zero data retention (Legacy ZDR and the beta EFS ZDR, which is listed for `api.anthropic.com` only) and for HIPAA readiness. For Legacy ZDR, that rating applies to a Covered Model (one that otherwise requires 30-day retention) only if the organization qualifies to use the model that way.